**Q: After upgrading our self-hosted runner, the alert that greps orchestrator logs for `retryable=true:` went silent. What changed?**

The log format did. Claude Code 2.1.318 (November 4, 2026) changed two log lines of the self-hosted runner orchestrator.

The `nack session=…` line now ends its fields with `reason=…`, placed after `retryable=…`. Because of that, scripts that match `retryable=true:` or `retryable=false:` need updating, and your alert is one of them.

The `ok session=…` line changed as well. It used to print only at debug level and on stderr. After the change it prints at every log level, on stdout, with `reason=…` after `jti=…`. If you have tooling that collects `ok` lines from stderr, point it at stdout.